**The tagline about making global trade easy**

"Make global trade so easy that there will be more of it." That sentence heads a plugin page in the Claude marketplace, where it appears alongside an option labeled "Add to Claude." The plugin it introduces is Flexport, which covers shipments, quotes, rates and freight bookings. Its address is claude.com/marketplace/plugins/flexport.